**We're hiring about forty people this quarter. Does Claude Platform give me anything better than adding each one in the web console?**

Use the Admin API. It lets you manage your organization's members, workspaces, invites and API keys from code, in place of manual work in the Claude Console. Onboarding and offboarding automation is one of its common uses, along with managing workspace access and auditing API keys. Both Claude Console and Claude Enterprise organizations can use it.

Plan your credential before you write the script. In a Claude Console organization, inviting a member is a sensitive action, and by default it accepts only an access token with the `org:admin` scope. A Console Admin API key won't work for that step.